**The `anthropic-version` header on Validate External Key**

`anthropic-version` is an optional string header accepted by the Claude API's Validate External Key endpoint, `POST /v1/organizations/external_keys/{external_key_id}/validate`, which checks an external key config against the customer's KMS (key management service). The example curl requests for this endpoint, both the one to `api.anthropic.com` and the Google Cloud (Anthropic managed) one, set it to `2026-10-21`:

```bash
-H 'anthropic-version: 2026-10-21'
```